**Viewing legacy Claude memory in Settings > Your Claude**

Settings > Your Claude is where a user on the legacy Claude memory experience views saved memory in the updated Settings layout. Selecting "Open" or "Manage" next to Claude's memory displays it. The view has one stated exclusion: Claude Duet's working notes are not included. A user can confirm that the account has legacy memory by looking for the Generate memory from chat history setting. Those with the older Settings layout click "View and manage memory" in Settings > Capabilities instead.